**Trying out an MCP server before it is part of an application**

A developer building a Model Context Protocol (MCP) server in Python needs a way to check that it works without hooking it up to a complete application. The Python MCP SDK covers this need with a tool it already includes, which offers real-time testing and debugging from a web browser. That built-in tool is the MCP Inspector.